**What other processes can see when the helper runs**

Values that Claude Desktop on 3P hands on the command line to a credential helper (your token-printing executable) are exposed in two ways: they are visible to other processes on the same device, and they are included in the diagnostic report. For that reason, let the helper retrieve any secret on its own, and put only non-secret values such as `--environment` and `production` in `inferenceCredentialHelperArgs`.